**Q: What's the basic checklist for keeping a Claude eval useful in production?**

Claude Academy's lesson on evals in production lists four steps:

1. Run a few cases on every pull request.
2. Keep a pull request from merging until it passes.
3. Run the full suite as one batch.
4. Grade a sample of live traffic every night.

The first two steps catch prompt edits that break cases before the edits ship. In step three, the full suite means every case you have, and it goes through the Batch API at half the usual token price. Step four catches drift, a slow loss of accuracy that comes as real inputs change.